When a law clinic student has bad news for a client, a point of case strategy or substantive advice to convey, a template letter is the wrong channel under the legal-clinic plugin in Anthropic's anthropics/claude-for-legal repository. Such content belongs in `/status client` or in a conversation, which for substantive advice means talking with the professor. This boundary is set by the plugin's `client-letter` skill, whose templates serve routine correspondence only.